A shared config file at a ticket-resale marketplace holds one "no reasoning" setting for all models. It succeeds on Claude Sonnet 5.5 in some requests, fails in others, and fails always on Claude Sonnet 5.6.

The setting is `thinking: {type: "between_tools"}`, which turns thinking off and works only on Claude Sonnet 5.5. Any other model returns 400 `"thinking.type.between_tools" is not supported for this model.`

On Claude Sonnet 5.5 itself, the Claude API returns a 400 in three cases:

- Effort is `xhigh` or `max`. Use `high` or below, or enable thinking.
- `display`, `budget_tokens` or `block_binding` is sent beside it.
- Effort changes per message, with an error such as `messages.N: output_config.effort 'low' differs from the 'high' in effect before it; ...`

The developer limits the setting to Claude Sonnet 5.5, sends it alone, and holds effort steady.